The security policy of anthropics/claude-code-action, the GitHub repository for Claude Code Action, states Anthropic's position on security in two parts. First, it says: "The security of our systems and user data is Anthropic's top priority." Second, it says that Anthropic appreciates the work of security researchers who act in good faith in identifying and reporting potential vulnerabilities.